Sprint planning for a genealogy-research app lists three new builds: a consent form where family-history societies agree to pay for Claude usage, a slider to limit that spending, and a disconnect button.

With Linked billing, a beta feature of the Claude API in which a customer's Claude organization pays for an app's usage, none of the three lives in the app. Customers approve the app, set any spend cap (a monthly limit on what the app can bill them) and unlink the app on Anthropic's pages. Anthropic also emails customers about the connection.

The team's work shifts accordingly. Product and support staff have to be able to explain those steps to the societies, and the engineers have to plan for what the app can't see, since the steps happen outside it.